DoorDash has tried to teach its teams that it is okay to throw away an idea, co-founder and CTO Andy Fang said in Anthropic's Office Hours interview with Boris Cherny. Engineers sometimes have a strong affinity for something they built that works, he noted. His reasoning was that model capabilities are changing so fast that people have to reimagine how they build, whether the thing is their setup or an agent.